**Why does my count of vanished chats exceed my count of delete events?**

*I tally Compliance API chats that now return 404 against `claude_chat_deleted` entries in the Activity Feed, and the first number is higher.*

Retention is one likely source of the gap. When your organization's retention policy deletes a chat, reading it returns 404 `not_found_error` with `Chat conversation not found`, but the Activity Feed records no `claude_chat_deleted` activity for it. Any reconciliation that relies only on delete activities misses those removals.

The same 404 also appears for a chat that was hard-deleted through an earlier Compliance API call, or one that belongs to an organization your key cannot read. Confirm each ID against a recent `claude_chat_created` or `claude_chat_viewed` activity.